A shop foreman starting the Claude for Manufacturing setup expects a menu of software brands and worries that his tools won't be on it. Step 1 of the `onboarding` skill offers no menu. It asks one open question per category, names no product, and accepts any name or none:

```
ERP / invoicing    "What do you use for orders and invoicing?"
Design / CAD       "What do you use for design or CAD, if anything?"
Maintenance / CMMS "What do you use for maintenance, if anything?"
Documents / mail   "What do you use for documents and email?"
```

The step checks reachability and shape only, and pulls no business data. Each answer goes into the profile's `### Systems` section with its name and one state: `live (supported)`, `live (custom)`, `file` or `none`.